A researcher has finished the scripts and reference notes for her Claude Code plugin skill. The main SKILL.md file is still blank, and she doesn't know what it must cover.

Plugin-dev's skill-development skill poses three questions. What is the skill's purpose, in a few sentences? When should it be used? That answer goes in the frontmatter description, with specific triggers. And how should Claude use the skill in practice?

Every reusable resource she built should be referenced, so that Claude knows how to use it. One way is a section like this:

```markdown
## Additional Resources

### Reference Files

For detailed patterns and techniques, consult:
- **`references/patterns.md`** - Common patterns
- **`references/advanced.md`** - Advanced use cases

### Example Files

Working examples in `examples/`:
- **`example-script.sh`** - Working example
```